A music-library agent on the Claude API tidies playlists of several hundred tracks. Its listing tool returns ten tracks per page, and its metadata tool accepts one track ID, so a large playlist takes a long series of calls.

Tool design drives that count. Returning more per call lets a heavy task finish in fewer calls, and each call avoided is one less wait for a first token. The developer has two changes available: raise the page size of the listing tool, and let the metadata tool accept several IDs at once.

Bigger results have a price. They add input tokens and make the context grow faster, and both effects have to be balanced against the calls saved. The developer should try a few page and batch sizes on the app's eval, timing each one.